The 404 status on the Compliance API's Security posture results endpoint has causes tied to the ID and to availability. It occurs when `organization_id` is not a UUID, names no organization or a deleted one, or names the parent organization, an organization under another parent, or one that a single-organization key does not cover. It also occurs when the organization is not on Claude Enterprise, Security posture is unavailable to it (as with a Claude Console organization), the Security posture page is turned off, or the endpoint does not serve it. If availability could not be checked, a later request can succeed.